For Files API purposes, the server API key of a self-hosted Claude Managed Agents deployment ranks alongside administrators: both reach all files on the server. A request made with that key isn't confined to one person's uploads or to particular sessions. Those limits apply to people with the `developer` or `user` role, who reach only what they uploaded and the files of sessions that they can read. The Files API is in preview on self-hosted servers and is off until a file store is provided.